Finding out which channels and campaigns generate leads, deals and won revenue calls for three data sets joined together: ad spend, Google Analytics 4 (GA4) data and CRM data. Within the Windsor.ai for CRM & Pipeline plugin for Claude, that join runs through Windsor.ai and yields measures such as cost per won deal, per opportunity and per lead. The part of the plugin that performs it is `blended-revenue-analyst`.